A vault in Claude Managed Agents (beta) holds at most 20 credentials. The vault is the collection of third-party credentials associated with an end user, registered once and referenced by ID when a session is created. Its entries can be MCP credentials (`mcp_oauth`, `static_bearer`, `wag`) or environment variable credentials (`environment_variable`), and the maximum of 20 is counted per vault.